**Too many group memberships, no matching role**

Belonging to many groups in Microsoft Entra ID can leave someone without a role on a self-hosted Claude Managed Agents server. Entra ID omits the `groups` claim from that person's token, so nothing lines up with the `roles` entries that map groups to roles. One fix is to limit the emitted groups to those assigned to the application. The other is to give people Entra ID app roles and put `groups_claim: roles` in the issuer entry.